**What belongs in the sign-off step of a Claude Fable 5.2 migration?**

*The breaking changes are fixed and the 400s are gone. I'm writing the last ticket and want it to be more than "monitor for a week."*

Give it three tasks. First, repeat your effort sweep, which means comparing effort levels on your own evals. Claude Fable 5.2 supports all five levels and defaults to `high`.

Second, measure cost and latency again and record new baselines. Coming from Claude Opus 5, prices change from $5 USD and $25 USD per million input and output tokens to $8 USD and $40 USD.

Third, review the system prompts, skills and other instructions you are bringing along, because they were designed for earlier models.